**Setting ANTHROPIC_API_KEY permanently on macOS and Linux**

`ANTHROPIC_API_KEY` becomes permanent for Claude Code on macOS and Linux when an export line is added to the shell's configuration file and the change is applied with `source`. For zsh, the default shell on macOS:

```bash
echo 'export ANTHROPIC_API_KEY="your-api-key-here"' >> ~/.zshrc
source ~/.zshrc
```

For bash:

```bash
echo 'export ANTHROPIC_API_KEY="your-api-key-here"' >> ~/.bash_profile
source ~/.bash_profile
```

Once set, the key takes priority over a Claude subscription, and usage is charged at API pay-as-you-go rates.